# Troubleshooting: MCP Registry publishing from GitHub Actions

These entries cover a GitHub Actions workflow that publishes a Model Context Protocol (MCP) server with `mcp-publisher`, the command-line tool for the MCP Registry. The registry is in preview, so breaking changes or data resets are possible before general availability.

## The OIDC login step does not work

OIDC (OpenID Connect) is the recommended authentication method, and it depends on a job permission. Confirm that the step runs `./mcp-publisher login github-oidc` and that the job declares both lines:

```yaml
    permissions:
      id-token: write # Required for OIDC authentication
      contents: read
```

The personal access token (PAT) example grants only `contents: read`, so a workflow adapted from it needs `id-token: write` added.

## The version in `server.json` differs from the git tag

The step that copies the pushed tag into `server.json` is optional and is commented out in the example workflows. To use it, enable the step and keep it ahead of `./mcp-publisher publish`:

```bash
VERSION=${GITHUB_REF#refs/tags/v}
jq --arg v "$VERSION" '.version = $v' server.json > server.tmp && mv server.tmp server.json
```

## Pushing commits never starts the workflow

The example trigger is `on: push: tags: ["v*"]`. It responds to version tags such as `v1.0.0`, so push a tag that begins with `v` to start the `ubuntu-latest` job.

## The server is not an npm package

The examples assume an npm-based local server, but that affects only the package release steps. The steps that publish to the MCP Registry stay the same for every package type.